# How to receive MCP Events webhooks in the MCP Inspector web client

The MCP Inspector can act as the webhook endpoint for a server's Events extension, accepting deliveries at `POST /webhooks/events` on its UI port. You need a modern-era connection to a server that declares the extension.

1. **Open a tunnel.** An MCP server delivers only to a public `https` address, so forward one to the UI port with either command:

   ```bash
   ngrok http 127.0.0.1:6274
   cloudflared tunnel --url http://127.0.0.1:6274
   ```

2. **Tell the Inspector the tunnel's URL.** Pass `--webhook-public-address`, set `MCP_WEBHOOK_PUBLIC_ADDRESS`, or enter it in **Client Settings → Webhook receiver (Events)**.

3. **Fill in the subscribe form** in the Events tab. It shows the event type's input and payload schemas, the headers its requests carry and an argument form. In the delivery-mode picker choose webhook. The picker covers poll, push and webhook but offers only the modes the type supports, followed by the chosen mode's options.

4. **Choose Use the Inspector's receiver**, which fills in the callback. If you see **Set a public address…** instead, step 2 is unfinished.

5. **Subscribe.** The Inspector generates the signing secret itself and provides **Copy** and **Regenerate**. The secret is masked wherever it is shown, the Protocol and Network tabs included. While the form matches a running subscription, the button reads **Unsubscribe**.

If the public address changes later, existing subscriptions do not follow it, so unsubscribe and subscribe again.

**Warning:** the tunnel forwards the whole port. Under default settings with `--web`, requests on the tunnel's hostname reach only the webhook receiver and `/healthz`. Keep that hostname out of `MCP_INSPECTOR_ALLOWED_HOSTS` and `ALLOWED_ORIGINS`, since adding it serves the page and its API token to anyone with the URL, and don't use `--dev` behind a tunnel.